**How do I tell the Claude API which of my customers a request is for?**

*We run a product on the Claude API with lots of end customers. Is there a way to register each one and get some kind of handle back?*

Yes. Call the Create User Profile endpoint, `POST /v1/user_profiles`, once for the end customer you want to register. A user profile is the Claude API's record of one of your platform's end customers. The response contains an `id`, which looks like `uprof_011CZkZCu8hGbp5mYRQgUmz9`, and that value is what you send on the requests you make on that customer's behalf. Store the `id` next to your own customer record so that you can look it up whenever you make a request for them.